**I've got a real mix of health paperwork, some lab results, a few handwritten letters from doctors, old prescriptions. I also heard Health Data Avatar already pulls in data from my wearable. Is that right?**

The wearable part is mistaken. The Claude marketplace listing for Health Data Avatar (HDA) describes wearables and apps as coming "soon", so they are not presented as available yet. Your paperwork does match what the listing covers. It says HDA helps users securely collect, structure, and search their medical data across lab results, handwritten letters, prescriptions, PDFs, scans, clinical notes, and health journals.